# Troubleshooting: limits of Claude's Microsoft 365 connector that look like faults

**An old email doesn't show up in search.**
Email search reaches each user's primary mailbox, including the Archive folder inside it, plus any shared mailboxes that the user can access. The Online Archive mailbox, also called the In-Place Archive, is a separate mailbox and isn't searched. If a retention policy has moved the message there, it won't appear in results.

**Claude won't add a member to a team or change a Teams setting.**
Write access in Teams stops at messaging. Claude can send a chat message, post or reply in a channel, or start a new chat. Teams settings, memberships, and permissions can't be modified through the connector.

**No write tools are available on a work or school account.**
For these accounts, an admin has to enable all write tools before Claude can use them.

**Setup with a service principal isn't possible.**
The connector offers user-level access only. Access with service principal authentication is not supported.

**Signing in with an Outlook.com address gives an authentication error.**
This happens when a personal Microsoft account is used with the work or school option. On Free, Pro, Max, and Ultra plans, choose the personal account option instead, which accepts personal accounts such as Outlook.com, Hotmail, Live, or MSN.

**The personal account option is missing.**
Team and Enterprise plans don't show it.